### Fixing `Remote Control session expired` and `Access denied` with `--teleport`

`Remote Control session expired` and `Access denied` are errors that Claude Code's `--teleport` flag can show when it connects to a cloud session, a Claude Code session running on cloud infrastructure. Two checks address them. First, run `/login` locally so your credentials are refreshed, and reconnect afterward. Second, make sure the account you are signed in with is the one that owns the session, since the connection token is tied to your account.